**Q: I administer Claude Code on the web, including self-hosted environments. What got easier in admin settings in early December 2026?**

Claude Code 2.1.334, released December 1, 2026, brought several admin improvements to Claude Code on the web:

- The Default environment list grouped environments under Anthropic-hosted and Self-hosted headings.
- In a self-hosted environment's admin details, any session's row opened to show its ID and any runner. Runner IDs also began wrapping instead of being cut off.
- Revoking a self-hosted session's or runner's token showed a message saying that the token was revoked.

To find a session's ID or see which runner it has, open that session's row in the self-hosted environment's admin details.